`msg.content`, where `msg = result.result.message`, holds the content blocks of a successful result from the Claude API's Message Batches API in the Anthropic Python SDK. Each block has a `type`, and the reply text is in a block whose type is `"text"`. The expression below picks the first such block, and its second argument to `next` makes the value an empty string if the message has no text block.

```python
for result in client.messages.batches.results(message_batch.id):
    if result.result.type == "succeeded":
        msg = result.result.message
        text = next((b.text for b in msg.content if b.type == "text"), "")
        print(f"[{result.custom_id}] {text[:100]}")
```